**When a plant's saved setup predates the current schema**

A plant may have been configured under an earlier schema, so a skill can find itself reading a profile whose version number is older. In that case the skill is not meant to rework the whole profile. It fills in just the fields that it needs and does not touch anything else. This behavior is required of the skills in the Claude for Manufacturing plugin by its config profile contract, `config-profile.md`, which belongs to the onboarding skill and governs the `## Plant context` block.